A sales trainer is tired of crowded slides and off-brand charts, and he wants to see how deck rules can be spelled out for Claude.

The PowerPoint rules in the applying-brand-guidelines example skill, a package of brand instructions found in Anthropic's claude-cookbooks repository, define four slide templates. The title slide carries the company logo, presentation title, date and presenter. The section divider shows a section title on a blue background. The content slide has a blue title bar over a white content area. The data slide holds charts or graphs and keeps the color palette.

Layout rules come with numbers. Margins are 0.5 inches on all sides, the title sits in the top 15% of the slide, and bullets indent 0.25 inches per level. A slide may hold a maximum of 6 bullet points, which addresses his crowding, and charts use brand colors exclusively.